Pressed to cut spending, Kofi proposes moving his team's whole decision-making agent to the smallest Claude model because it should be cheapest. A low cost per task only counts when the answers are right, so the move needs an eval first.

The Claude Cookbook cost optimization guide (August 9, 2026) tested this on the Claude API with ten insurance claims. Haiku was the cheapest model in the comparison at $0.0200 and $0.0189 per task, and it ran without an effort value, since Haiku 4.5 takes no effort parameter. It passed 7/10 in the first trial and 4/10 in the second, a 55% pass rate against a bar of 10/10. That made it underpowered for adjudicating those claims alone. The same guide still uses Haiku for more mechanical steps, such as gathering facts for a Sonnet call that makes the decision.